**Which parts of Claude's tool request do I need to keep, and what is each for?**

*I'm writing a dispatcher and was going to throw away that `toolu_...` value.*

Hold on to it. A `tool_use` block, which is how a Claude API response asks for a client tool, includes three fields:

```json
{
  "type": "tool_use",
  "id": "toolu_01A09q90qw90lq917835lq9",
  "name": "get_weather",
  "input": { "location": "San Francisco, CA", "unit": "celsius" }
}
```

`name` tells your dispatcher which tool to run. `input` is the object to pass to it, conforming to the tool's `input_schema`. `id` uniquely identifies this particular block, and you send it back as `tool_use_id` so that the result can be matched to the call. Blocks for computer use and browser use member tools also carry `toolset_name`, which the dispatcher should use alongside `name`.